An agent that has been turned against its operator can request any access within its signed maximum and be granted it, warns the README of Anthropic's `openshell-policy` quickstart for NVIDIA OpenShell. The grow, promote and shrink operations are "no defence" there; they only keep standing access close to actual use, limiting accidents. Hence the advice to "sign only a ceiling you would accept an agent holding all of" and to read the Threat model part of `ARCHITECTURE.md` before depending on it. In staging (Discover) and production (Run) alike, the security boundary is that ceiling.